**`error.details.error_code` in Archive Workspace responses (Claude API)**

`error.details.error_code` is the place in the response body where the Claude API's Archive Workspace endpoint reports its endpoint-specific error codes. Those codes are `sandbox_egress_restricted` (HTTP status 403) and `storage_attached_during_archive` (HTTP status 409). They are not the only possible failures: `POST /v1/organizations/workspaces/{workspace_id}/archive` can also return the general HTTP errors that any Claude API method can return.